Before reviewing a contractor's work on a video feature for a fitness-coaching app, Ines wants a checklist of what the bridge class should offer to the C# code.

The UI Integration Guide for Zoom Video SDK Windows, found in the Zoom plugin in anthropics/knowledge-work-plugins, shows the public surface of `ZoomSDKManager`, the C++/CLI wrapper between WinForms and the native SDK:

```cpp
public:
    // Managed events for C# consumption
    event EventHandler<SessionStatusEventArgs^>^ SessionStatusChanged;
    event EventHandler<VideoFrameEventArgs^>^ PreviewVideoReceived;
    event EventHandler<VideoFrameEventArgs^>^ RemoteVideoReceived;
    
    bool Initialize();
    bool JoinSession(String^ name, String^ token, String^ user, String^ pw);
    bool StartVideo();
```

There are three managed events. `SessionStatusChanged` carries `SessionStatusEventArgs`, while `PreviewVideoReceived` and `RemoteVideoReceived` both carry `VideoFrameEventArgs`. There are also three methods, `Initialize()`, `JoinSession` and `StartVideo()`, and each returns `bool`. `JoinSession` takes four managed strings: `name`, `token`, `user` and `pw`. Ines can compare the contractor's header against this list.